# Troubleshooting compile errors with the Zoom Meeting SDK for Linux

The Linux guide in the Zoom plugin for Claude describes three compilation problems that developers meet with this C++ SDK. It presents them as general patterns and notes that specific methods and types may vary by SDK version.

## Symptom: "invalid new-expression of abstract class type"

**Cause.** An event listener class has left a pure virtual method unimplemented. The SDK's listener interfaces, for example `IMeetingServiceEvent` and `IMeetingParticipantsCtrlEvent`, have many such methods.

**Fix.** Implement all of them. An empty body is enough for events that the application ignores. The full list is in the SDK headers, so compare the class against the header.

## Symptom: an undefined type, such as `AudioType` or `time_t`

**Cause.** Some SDK headers don't include their own dependencies.

**Things to try.** The guide offers three suggestions:

1. Place standard library includes (`<ctime>`, `<cstdint>`) ahead of the SDK headers.
2. Include related SDK headers in dependency order.
3. Find out which header defines the missing type.

The first suggestion looks like this:

```cpp
#include <ctime>
#include <cstdint>
#include "meeting_service_interface.h"
```

## Symptom: a method signature doesn't match

**Cause.** The code may have been taken from a reference sample, and those samples may have outdated method names.

**Fix.** Verify the method against the actual SDK header file. Where a sample and a header disagree, the header is authoritative.

All three cases involve reading the headers shipped with the SDK: for the list of pure virtual methods, for the location of a type's definition, and for a method's current name and signature.